**`/usage-credits` confirmation step in Claude Code**

`/usage-credits` is a Claude Code command that can send a request to the admins of a user's organization. Its behavior changed in Claude Code 2.1.211, which was released on July 15, 2026. From that version the command asked the user for confirmation first, and the request went to the organization admins only after that step.